**Resource accessors in the Anthropic Rust SDK**

`client.messages()`, `client.models()`, `client.files()`, `client.skills()`, `client.user_profiles()` and `client.organization()` are resource accessors in the Anthropic Rust SDK (`anthropic-sdk-rust`). An accessor is a method on the client that groups the API methods for one resource. Every method in a group takes its own params struct, such as `MessageCreateParams` or `ModelListParams`, and awaiting the call yields the response type defined for that method.

```rust
// params: MessageCreateParams
client.messages().create(params).await // Message
```